**Q: Bit nervous about this one. If I tweak my coordinator for a single Claude Managed Agents session through `agent_with_overrides`, will that clobber the carefully tuned workers on its roster?**

Workers referenced by ID are untouched. In a multiagent session (beta), `agent_with_overrides` changes configuration for that session on the coordinator and on its `self` copies, the instances it spawns through a `{type: "self"}` roster entry. Overrides never propagate to roster agents named by ID, whether as a bare string or as `{type: "agent", id, version?}`. Those always run with their own as-created configuration.

One check still spans the whole team: if a session's `model` override changes an inference geography pin (`model.inference_geo`) so that the coordinator and roster no longer match, session creation fails with a 400 validation error.